**If I update where a Managed Agents vault credential's secret gets injected and only send `header`, does the `body` setting get switched off?**

It does not. In the beta Claude API for vaults, the `BetaManagedAgentsInjectionLocationUpdateParams` object changes which parts of an outbound request the secret is substituted into, and any location you leave out keeps its current setting. Both fields, `body` for the request body and `header` for a request header value, are optional booleans.

```json
{
  "header": true
}
```

This example enables substitution in header values and leaves `body` as it was. One constraint applies to every such update: at least one location must be enabled after the change, so the result cannot have both `body` and `header` turned off.